# Decision guide: rename your command or turn off Claude Code's built-in one?

A line in Claude Code that begins `to use your /ship` or `to use your /steward` says that your custom skill or command didn't load. One example is `to use your /ship, turn ship-local off in skillOverrides`. The name collides with a built-in command: `/ship` opens a pull request and keeps working on it, and `/steward` picks up one that's already open.

**Do you want to keep using the built-in commands?** Rename your skill or command and restart Claude Code.

**Do you prefer your own version under its current name?** Remove any `skillOverrides` entry that turns off your own command, disable the built-in version in settings, and restart. Which setting you use depends on what you want gone:

| Goal | Setting | Minimum version |
| :- | :- | :- |
| Drop only the built-in `/ship` | `"ship-local": "off"` under `skillOverrides` in a settings file | v2.1.333 |
| Drop the built-in `/ship` and `/steward` | `CLAUDE_CODE_DISABLE_SHIP` environment variable | v2.1.331 |

The first key is `ship-local` because that is the built-in `/ship` command's name in settings. It leaves the built-in `/steward` in place, so a custom `/steward` calls for the second row.

**Who should the environment variable affect?** The entry is the same in both places:

```json
{
  "env": {
    "CLAUDE_CODE_DISABLE_SHIP": "1"
  }
}
```

Put it in your user settings file to make the change for yourself. Put it in a project's `.claude/settings.json` to cover everyone who starts sessions in that project's top folder.